**Who answers for what flows through an MCP tunnel, and who locks down the network around the proxy?**

Your organization, on both counts. With MCP tunnels on Claude Platform (research preview), you are responsible for all content and traffic that transits the tunnel, and for complying with applicable third-party acceptable-use policies, Cloudflare's included, since the transport runs on Cloudflare's network. You also restrict network access for the proxy and for your Model Context Protocol servers, and you adhere to Anthropic's deployment guidance.

Anthropic's side includes tunnel access control and ensuring that Claude sends requests only to tunnels owned by your organization. Neither of those replaces the network restrictions that you apply around your own components.